**My manager asked whether moving off `computer_20251124` means throwing away our Computer Use integration and guessing our way through a rewrite. What do I tell her?**

Tell her there is a defined route. An integration built on the `computer_20251124` Computer Use tool can move to `computer_toolset_20260801` by following Anthropic's documented migration steps, so nobody has to guess.

For scoping, note what the destination looks like. `computer_toolset_20260801` is a toolset on Claude Platform: it is made up of member tools, takes configs, offers batch actions, and uses `toolset_name` on results. Go through the migration steps with those pieces in mind, and check the toolset's API support before you commit to a schedule.